Hearing what's new and seeing it "in the wild" were the two roles that Anthropic assigned to its pair of events when it described the Tokyo program for 11 June 2026. The first role, hearing what's new, belonged to Code with Claude. The second belonged to the added day of founder stories, builder deep-dives and workshops, which Anthropic called Code with Claude: Extended.